**`TeamChatClient` import and construction in Zoom Rivet**

`TeamChatClient` is the Team Chat client class that the Zoom plugin's Rivet getting-started pattern imports from `@zoom/rivet/teamchat`. The plugin is a partner-built entry in Anthropic's knowledge-work-plugins repository. Its JavaScript example instantiates the class with `new TeamChatClient({...})` inside an async immediately invoked function, meaning an async arrow function that is called as soon as it is defined.

```javascript
import { TeamChatClient } from "@zoom/rivet/teamchat";

(async () => {
  const teamchatClient = new TeamChatClient({
    clientId: process.env.RIVET_CLIENT_ID,
    clientSecret: process.env.RIVET_CLIENT_SECRET,
    webhooksSecretToken: process.env.RIVET_WEBHOOK_SECRET_TOKEN,
    installerOptions: {
      redirectUri: process.env.RIVET_REDIRECT_URI,
      stateStore: process.env.RIVET_STATE_STORE_SECRET,
    },
    port: Number(process.env.RIVET_PORT || 8080),
  });
})();
```